Claude Code, Fast mode, and Claude Security appear as separate capabilities in custom roles on Claude Enterprise plans. The Claude Code capability gives access to Claude Code. Fast mode gives access to faster model options for Claude Code. Claude Security lets members find and fix security vulnerabilities in their code with Claude, although starting fixes there isn't possible when the Claude Code cloud sessions capability is off.